**Files API rate limit**

The Files API rate limit allows approximately 500 requests per minute for file-related API calls. The figure is approximate, so it should not be treated as an exact count. A higher limit can be requested from Anthropic, and the way to ask is to contact the sales team at sales@anthropic.com.